A prune or cascading delete in Argo CD could remove a Secret that sits among an Application's manifests. That risk matters when the Application deploys the MCP tunnel stack for Claude Enterprise and you bring your own certificate authority (CA). To keep either operation from removing it, leave one object outside those manifests: the Secret for your CA.